Numbers and prose are tangled together in the eval log of a Claude-based debate prep tool, where scores look like "7.2 - well sourced". The developer wants them separated without losing track of which comment belongs to which score. A `results.jsonl` row in the `/claude-api hillclimb` workflow, the iterative eval loop for Claude apps, uses two sibling keys joined by metric id:

```json
{ "grade": {"pass": 1, "quality": 7.2, "verbosity": 3.0},
  "explanation": {"quality": "Cites two sources; balanced."} }
```

`grade` holds the scores. `explanation` is optional and holds the judge's reasoning for metrics of kind `judge`, which is why only `quality` has an entry above. The `{metric_id: number}` dict is one of three accepted forms of `grade`; a plain bool or a plain number is valid too.